Restructuring the contributor ladder, rewriting Code of Conduct content, or making a material change to governance cannot be completed by the Model Context Protocol (MCP) Governance Working Group acting alone. Unlike editorial fixes to its governance documentation, which land autonomously, each of these needs a further sign-off, reached by the route in the charter's Authority & Decision Rights. The required approval comes from the Core Maintainers.